**Questions and Answers: Claude and Engineering Work at Travelers**

These answers reflect Anthropic's customer case study about Travelers, "Deepening risk expertise through AI."

**Who at Travelers received Claude assistants in January 2026?**
That month, nearly 10,000 people were given Claude assistants. They held four kinds of roles: engineers, data scientists, analysts and product owners.

**Did access stay at that level?**
It did not. After the January 2026 rollout, access expanded to nearly 25,000 employees.

**What does Claude Code do for Travelers?**
The case study credits Claude Code with advancing modern engineering practices at the company. The practices it names are code generation and analysis, documentation, and testing.

**How has engineering output changed?**
Three changes are reported by Anthropic's case study. Travelers teams are writing more code. They are committing code, that is, recording their changes, more frequently. They are also merging code into Travelers' environment faster, where merging is the act of combining changes with shared code.

**How does Travelers' AI leadership describe the relationship with Anthropic?**
Matt Gorman, who is Chief AI Officer at Travelers, said that the partnership "is important to how we execute on AI at scale." Gorman added that the company pairs Anthropic's "leading assistants and models with Travelers' proprietary data and expertise to help drive our agenda across the enterprise."